`sandbox.failIfUnavailable` can go in any Claude Code settings file (user, project, local, or managed), with limits on project and local settings. Managed deployments that require sandboxing can pair it with `enabled` in `managed-settings.json`, the settings an organization deploys to its machines:

```json
{
  "sandbox": {
    "enabled": true,
    "failIfUnavailable": true
  }
}
```

Check your machines before deploying it. The sandbox runs on macOS, Linux, and WSL2, and on a platform it doesn't support, Claude Code doesn't start with this key on.